A science journalist has found one paper on sleep and memory and wants three things before his deadline: a summary of that paper, other studies like it, and the complete text to check a figure. He wonders how much of this Claude can fetch for him.

With the PubMed connector for Claude, most of it is within reach. The connector can search articles, retrieve their metadata and abstracts, find related research, and access full-text content.

The last item carries a condition. Full text is available only when the article is in PubMed Central (PMC), the full-text archive that the connector accesses alongside PubMed's biomedical citations. If his paper is in PMC, Claude can retrieve the whole article. If it is not, the connector will not supply the full text, and he works from the metadata, the abstract and the related research.